**I'm string-matching "429" in error messages. Surely Rust has something better?**

*When Claude rate-limits me I want to log it and move on, and let everything else bubble up. I'm using the Anthropic Rust SDK.*

Match on types. Every failed call returns a `CallError`, and its `CallError::Api` variant holds errors that came from the API. Add a guard that compares `error.kind()` with `ApiErrorKind::RateLimit`, then forward the remaining failures in a last arm:

```rust
match client.messages().create(params).await {
    Ok(message) => println!("{}", message.text()),
    Err(CallError::Api(error)) if error.kind() == ApiErrorKind::RateLimit => {
        eprintln!("Skipping, rate limited: {error}");
    }
    Err(error) => return Err(error.into()),
}
```

The SDK (beta) also retries 429 responses up to two times by default.